**How to trace a change in what Claude can do in a Slack channel with Claude Tag read-only mode on**

Read-only mode refuses some manual changes in claude.ai and Slack, yet several routes remain open. These steps are for Claude Enterprise organizations using the beta Claude Tag API. A Claude Tag Bundle gives Claude access and holds items such as instructions, repositories, plugins, credentials and domains.

1. **Check the settings.** On a channel, manual edits to `instructions` and `model` are refused, because the only exception is an edit made in Slack on a group direct message. The environment (`environment_id`) can change by hand only to start or stop using a self-hosted runner pool.

2. **Inspect Bundle contents.** Organization owners and Claude Tag admins can still create Bundles and edit them in claude.ai, and some other people can make limited changes. People able to edit the channel can also alter what the channel's own Bundle holds.

3. **Look at the on-call Bundle and the channel's own Bundle.** People may attach, detach or delete these two wherever they're attached. Nobody will have manually switched a Bundle to or from on-call status, since both directions are refused.

4. **Check attachments of other Bundles.** The mode blocks attaching and detaching them on a channel, group direct message or workspace, and blocks deleting one that is attached to such a place. It permits attachment changes elsewhere, so look at the Slack defaults, which are Claude Tag's **Slack** page in claude.ai.

5. **Review channel rules.** These apply one Bundle across many channels and fall outside read-only mode. A newly set rule can grant a Bundle's access in your channel without anyone attaching it there directly.